`docker cp` is the shortcut that the `verify` skill in Anthropic's claude-quickstarts computer-use-demo uses to skip an image rebuild. It copies the local sources over the copy baked into the `cu-verify` container:

```sh
docker cp computer_use_demo/. cu-verify:/home/computeruse/computer_use_demo/
```

Timing matters. The copy has to be made before the first browser session compiles the script, because once a session has run, Streamlit's file watcher does not notice files replaced this way.